**Code review: the judging block of `evaluate_end_to_end`**

Under review is the Python block in the Claude Cookbook RAG (retrieval augmented generation) guide that asks Claude Sonnet 5.5 whether a generated answer matches the reference answer. Logging lines are omitted, and `get_text` is the guide's helper for the reply's text.

```python
try:
    response = client.messages.create(
        model="claude-sonnet-5-5",
        max_tokens=1500,
        messages=[{"role": "user", "content": prompt}],
        stop_sequences=["</evaluation>"],
    )
    response_text = get_text(response)
    match = re.search(r"<is_correct>(.*?)</is_correct>", response_text, re.DOTALL)
    if match is None:
        raise ValueError("no <is_correct> tag in judge response")
    is_correct = match.group(1).strip().lower() == "true"
    if is_correct:
        correct_answers += 1
    results.append(is_correct)
except ValueError as e:
    is_correct = "true" in response_text.lower()
    results.append(is_correct)
except Exception as e:
    results.append(False)
```

**Stop sequence.** It matches the last tag of the format that the prompt requests, `<evaluation><content><explanation>Your explanation here</explanation><is_correct>true/false</is_correct></content></evaluation>`. In that format the reasoning comes first and the verdict second, inside a budget of 1500 output tokens.

**Regex in place of an XML root.** Claude Sonnet 5.5 may open with the `<evaluation>` tag or with a brief preamble, so the code does not assume a particular root element. Trimming and lowercasing the captured text lets ` True ` count as a pass.

**Fallback branch.** When the tag is absent, the word "true" anywhere in the reply produces a `True` entry in `results`. That branch never touches `correct_answers`, so the accuracy and the list can disagree.

**Catch-all branch.** Every other failure inside the block marks the question False. Accuracy still divides by the full question count, so such failures lower it.